**My sidebar in the Claude Desktop Code tab is full of finished sessions. How do I clear them out, and is it harmless?**

Hover over a session in the sidebar, open its menu, and select **Archive**. The session moves to your archived sessions.

It isn't always harmless. If the session has a worktree, an isolated Git copy of the project, archiving can lose work in it, so save what you want first. Copy gitignored files such as `.env` to a folder outside the worktree, since they don't count as changes and Desktop can delete the worktree. If Desktop asks about uncommitted changes, **Archive anyway** discards them; cancel and commit them if you want to keep them.